The algorithmic-art skill in Anthropic's anthropics/skills repository requires the algorithmic philosophy, the text Claude writes before coding p5.js art, to stress craftsmanship multiple times. The final algorithm should appear as though it took countless hours to develop, was refined with care, and comes from someone at the absolute top of their field. The skill calls this framing essential and offers phrases to repeat: "meticulously crafted algorithm," "the product of deep computational expertise," "painstaking optimization," and "master-level implementation."